For a trade-show demo, the maker of a knitting-pattern designer wants a single run of its agent to use any available region. The agent, built on Claude Managed Agents, normally keeps model processing in the US. The plan so far is to edit the agent before the demo and edit it back afterward.

A per-session override avoids both edits. The agent's model configuration keeps its pin of `inference_geo` to `"us"`, which means inference only on US-based infrastructure. The demo session supplies `"global"` as its own `inference_geo`, letting inference run in any available geography for performance and availability.

Timing is the condition to remember: the override is given when the session is created. Other sessions of the same agent go on using the pinned value. This works on the Claude API and Claude Platform on AWS.